Server API key, inference credential, and environment key are the three credentials of self-hosted Claude Managed Agents, where you host both the service and the sandboxes. Each one covers a different link. The server API key authenticates requests made to your server, `cma-server`. The inference credential belongs to the server and authenticates its model calls to your inference provider. The environment key belongs to workers, the programs that poll the server and run an agent's shell and file tools, and it covers one environment's work queue and that environment's sessions.